After an upload is deleted from claude.ai through the Compliance API (Claude Enterprise only), duplicates may live on in two places: inside a chat's cloud session, and in the copy that a chat with code execution on holds for running code. Chat deletion addresses both, with a limit. It removes the sessions that were started for the chat and leaves any sessions that those sessions started in turn. For the code execution copy, all chats using the file must be deleted. Neither copy is covered by the Delete file endpoint.